**Worked example: preparing a shell for EFS storage requests with the `ant` CLI, the Python SDK and cURL**

Priya has the admin role in her organization and wants to manage an Amazon S3 bucket for customer-owned storage, a feature of the Enterprise Frontier Safeguards (EFS) beta, through the Admin API. Her shell already exports `ANTHROPIC_API_KEY` from earlier work.

She begins with the credential. These requests call for an access token with the `org:admin` scope, so she stores hers and clears the key:

```bash
export ANTHROPIC_AUTH_TOKEN="<org:admin access token>"
unset ANTHROPIC_API_KEY
```

The second line matters. With both variables present, the `ant` CLI and the Python SDK would each send the API key and not the token.

Headers come next, and the work depends on the tool. In cURL she writes three herself on every request: `anthropic-version: 2026-10-21`, `anthropic-beta: efs-2026-10-01`, and `authorization: Bearer` followed by the token. The CLI and the Python SDK fill in the credential and the version header. They also add the beta header when a request concerns an External Storage, which is Anthropic's record of her bucket. For a workspace request that sets `inference_data_privacy`, as attaching does, she gives `efs-2026-10-01` to the CLI through `--beta` or passes it to the SDK.

Suppose the API refuses one of her requests. The CLI prints the entire response body, and she reads `error.details.error_code` from it. In Python the call fails instead, and she finds the same field in the error's text, which holds the entire body.